The data handling terms for dreams in Claude Managed Agents name three applicable endpoints: `/v1/agents`, `/v1/sessions` and `/v1/environments`. Dreams are research preview jobs that reorganize a memory store from past sessions. Under these terms, they are not eligible for HIPAA, and they are not eligible for zero data retention (ZDR) except for self-hosted Managed Agents under Legacy ZDR.